**Q: Which command in Claude's Marketing plugin writes copy? And what formats does it handle?**

A: Use /draft-content. In the Marketing plugin for Claude, that command drafts six kinds of material: blog posts, social media, email newsletters, landing pages, press releases and case studies. Its drafts come with channel-specific formatting, meaning the format is matched to the channel the piece is written for, and with recommendations for SEO (search engine optimization). The plugin's listing on claude.com suggests it when you are writing any marketing content. A single newsletter belongs with /draft-content, while a series of emails with timing and branching logic is the job of the plugin's /email-sequence command.